Half of a client workshop is missing from the notes, and Ingrid, who administers Claude for a consulting agency, wants to know if the note-taker was paused or left early. A freelancer from outside the agency also attended.

In the Claude Compliance API, `meeting_assistant_updated` covers what happens with the Claude Meetings assistant around a meeting: it joined, did not join or left; it was asked to pause or resume; or it was told whether to treat an external guest as a colleague in that meeting.

A member's standing list of trusted guests is logged separately. `meeting_trusted_guest_added` records a member adding an external guest to their list of trusted guests for meetings, and `meeting_trusted_guest_removed` records taking one off.

```http
GET /v1/compliance/activities?activity_types[]=meeting_assistant_updated&activity_types[]=meeting_trusted_guest_added&activity_types[]=meeting_trusted_guest_removed
```